The migration script reported success, yet the agent that moves a retailer's data warehouse still treats the job as unfinished. The outcome sits in the application's queue and hasn't been sent to Claude.

This is how async tools work on the Claude Messages API. An async call is one whose first `tool_result` had `status: "running"`, and it counts as running until its final result, a `tool_result` block without `status: "running"`, is present in `messages`. The API reads a call's state only from the conversation. It holds no connection open during a wait, measures no timeout, and doesn't report which calls are running.

The fix is to take the outcome from the queue and add it to the next `user` message under the call's `tool_use_id`:

```json
{ "type": "tool_result", "tool_use_id": "toolu_01", "content": "Migration finished." }
```

Such later results require Claude Opus 4.8 or a newer model; older models return a 400 error.